Claude Code's native installer is the recommended way out of npm-specific permission errors for someone who previously installed Claude Code with npm. Switching to it takes one command:

```bash
curl -fsSL https://claude.ai/install.sh | bash
```

The native installer can hit permission errors of its own. In that case the target directory may not be writable, so its permissions are the thing to check. After a switch from npm, `claude --version` in a new terminal shows whether the old version is still the one that runs.